# Decision guide: where to run slow work for Claude Code cloud sessions

In an Anthropic-hosted cloud environment, each place that can run a long job has its own time limit. Match the job to the place.

**Several installs that every session needs.** Use the setup script, the Bash script that runs before Claude Code launches. Keep it under roughly five minutes, since the environment isn't cached when setup runs longer. Independent installs can run side by side with `&` and `wait`.

**One download that can't fit in five minutes.** Take it out of the setup script and launch it in the background from a SessionStart hook, a hook that runs as a session starts. Claude Code cancels a `command` hook at 600 seconds unless you set `timeout`, in seconds, on the hook entry. A hook run with `async: true` isn't held to the timeout.

**Builds and tests that Claude runs during the session.** If they routinely outlast the command timeout, add `BASH_DEFAULT_TIMEOUT_MS` and `BASH_MAX_TIMEOUT_MS` to the environment's variables. The unit for both is milliseconds, so `BASH_DEFAULT_TIMEOUT_MS=600000` sets a 10-minute default.

**Commands that must continue past their timeout.** Claude Code can move a timed-out command to the background and let it run until its background time limit, at which point Claude Code stops it. A `BASH_DEFAULT_TIMEOUT_MS` value above `1800000` extends that limit along with the foreground default.

**Work that exceeds the hosted VM's resources.** Run it elsewhere. Remote Control lets you run Claude Code on your own hardware, and a self-hosted environment runs cloud sessions on compute your organization operates.